Suppose a business lets its customers submit prompts they wrote and hands Claude's responses straight back. That describes a model gateway or resold API access. Suppose instead that customers author the instructions for their own agents and receive anything the agents produce. That describes an agent or app builder. Claude Platform labels offerings either promptable or non-promptable depending on end-customer abilities, and both of these products, in their typical versions, get the promptable label.